**Avoiding a mix-up between Carbone, Mustache and Handlebars**

Mustache and Handlebars are templating languages separate from Carbone, and their syntax could be confused with Carbone's when a template is being written. Made-up syntax is a second risk. Preventing both problems in Claude's work is a purpose that the Claude plugin marketplace listing assigns to the Carbone Skill, the official reference for the Carbone declarative templating language. The listing names those two languages as examples of what Carbone syntax should not be confused with.